**Q: SKILL.md is finished. What's left before Anthropic's Small Business plugin actually routes requests to my skill?**

Register it. The plugin's skill authoring reference says to add the new skill to the routing table of `smb-router`, the plugin's router. The entry carries the trigger phrases that the owner actually uses and any connector (connected tool) that the skill requires. The connector field matters because the router refuses to route to a skill whose required connector isn't connected.

After registration, offer the owner a schedule if the task recurs. In the reference's words, scheduling is what turns "a skill I could run" into "something that happens without me."